**Q: I just granted the missing GitHub repo in Claude Tag. Can I go back to the same Slack thread and ask Claude to try again?**

Start a fresh thread in the channel instead, and name the repository in the first message. Naming it matters because a grant only makes a repository available to Claude. A session starts with no repositories checked out, and Claude clones one when the request names it or when someone in the thread says which repository to add.

A first message such as "In the billing-service repo, fix the failing test and open a draft PR" gives Claude the repository up front. Ask your team to open code tasks the same way.